**Where can I see the half-written block in a paused response?**

*New to Resumable Messages on the Claude API. When the output gets cut off mid-sentence, can I still look at what had been written so far?*

Yes, read `incomplete_content`. With Resumable Messages (beta) enabled, a response that stops at `max_tokens` or the server timeout includes this list, which shows the unfinished block from its beginning. The item's type is the block's own type with the prefix `incomplete_`, so a cut-off `text` block appears as `incomplete_text`.

Don't assume the list has an item. A response that stops between two blocks has nothing half-written, so `incomplete_content` is empty. A raw stream doesn't fill the field either; there, the SDK's streaming helpers populate it.